The output template of the ticket-triage skill, from Anthropic's customer-support plugin, opens with a header block:

```
## Triage: [One-line issue summary]

**Category:** [Primary] / [Secondary if applicable]
**Priority:** [P1-P4] — [Brief justification]
**Product area:** [Area/team]
```

Five sections follow it: Issue Summary, which is 2–3 sentences on what the customer is experiencing, then Key Details, Routing Recommendation, Suggested Initial Response and Internal Notes.